Before executing mass tagging, list migration, field cleanup or data import, one component of the ActiveCampaign plugin for Claude always shows a preview of the changes and gives a warning about automation triggers, according to the plugin's marketplace listing. Those four tasks are the bulk contact operations that it carries out, and the component's name is `data-operations`.